"Zero Trust for AI agents," a security guide from Anthropic, tells readers to treat "auto-update on" and "verify signatures before deployment" as complementary, not contradictory. The first practice lets a component update automatically, and the second checks a change's cryptographic signature before it is deployed. In the guide's account, signed updates from a trusted supplier should flow through automatically, while unsigned changes should be rejected outright.